**Where the advisor tool helps most in computer use**

The advisor tool (beta) lets an executor model on the Claude API consult a higher-intelligence advisor model. For computer use, Anthropic says it is most useful on long-horizon tasks where most turns are mechanical clicking but occasional planning moments benefit from Opus-level reasoning. Its May 13, 2026 article lists choosing which tab to open, recovering from an unexpected modal, and deciding whether to abandon a strategy as such moments. Anthropic claims the result is close to advisor-solo quality while the bulk of token generation happens at executor rates.